A request such as "read this PDF" can leave a skill unused even when the skill's description fits it perfectly. Basic tools are enough for a simple one-step job, so Claude may just do it. Queries that are specialized, complex or made of several steps behave differently and reliably bring in a skill whose description matches. The underlying rule is that Claude turns to skills only for work it cannot easily manage alone. This account, which refers to no particular model version, comes from skill-creator, a skill in Anthropic's claude-plugins-official repository on GitHub.